The string `"user_deleted"` marks a Claude API response as the result of deleting a User. It comes back after a member is removed from an organization with `DELETE /v1/organizations/users/{user_id}`, the beta Remove User endpoint, and no other value is used for Users. Code that looks for this string finds it in the response's `type` field, which holds the deleted object type.